Sana tests software for a food-delivery app. She wants her test suite to run offline, so she needs a fake reply that imitates a successful removal of a callback registration from the company's Claude organization.

The call she is imitating is the Claude API's Delete Organization Webhook Endpoint method, `DELETE /v1/organizations/webhooks/{webhook_endpoint_id}`. On success it returns HTTP 200 with a JSON body of this shape:

```json
{
  "id": "id",
  "type": "webhook_endpoint_deleted",
  "webhook_endpoint_id": "webhook_endpoint_id"
}
```

In a real reply, `webhook_endpoint_id` holds the deleted endpoint's ID, and the deprecated `id` always has the same value, so her fixture should give both fields one value. The real method is in beta: it requires `anthropic-beta: webhooks-2026-10-07`, returns `404` until Anthropic turns the feature on for the organization, and is unavailable with HIPAA readiness enabled.